**Is a Managed Agents session recorded as one big span?**

*First time tracing anything! I figured a Claude Managed Agents session would show up as a single entry with a start and an end. Instead I see lots of rows. What are they all?*

OpenTelemetry breaks the work into spans, each one a step. A session gets a span for every Sessions API request and a turn span, `anthropic.session.turn`, for every agent turn. When a request starts a turn, that turn is a child of the request's span.

Open a turn and you'll find a span per model request, a span per outcome evaluation, and a span per tool that the API runs. The tool spans have some exceptions, which the tool span entry of the OpenTelemetry span reference lists.